**Two ways data can leak around a Managed Agents upgrade**

Network policies on Kubernetes may not stop a sandbox from sending data out, because certain network plugins allow pings to get past them. Separately, secrets could have been exposed by releases of self-hosted Claude Managed Agents earlier than 0.20.0. Each risk has a matching task when you upgrade to 0.20.0. For the network gap, confirm that pings are blocked; for the exposure, work out which secrets need replacing.